# Worked example: inventorying Java and PHP clients across cloud platforms

A company runs a Java backend and a PHP storefront, and both are moving to the Anthropic SDK releases for Claude API version `2026-10-21`. An engineer lists each client to see whose key header moves from `X-Api-Key` to `Authorization: Bearer`.

**Java.** `apiKey` on the `AnthropicOkHttpClient` builder switches to the bearer form. `FoundryBackend` continues with `x-api-key`. `AwsBackend`, `BedrockBackend` and `BedrockMantleBackend` were sending bearer tokens before the upgrade, so they need nothing.

**PHP.** `Anthropic\Client` switches. So does `Anthropic\Aws\Client`, for both `apiKey` and `ANTHROPIC_AWS_API_KEY`. `Anthropic\Foundry\Client` stays on `x-api-key`, and `Anthropic\Bedrock\MantleClient` was already a bearer client.

AWS is where the two languages differ. Java's `AwsBackend` does not change, while the PHP AWS client does, along with Python `AnthropicAWS`, `@anthropic-ai/aws-sdk`, Go `aws.ClientConfig`, Ruby `Anthropic::AWSClient`, and C# `AwsClientOptions` in the `Anthropic.Aws` release that depends on v13.

The two main clients go through a gateway that reads `X-Api-Key`. In Java the engineer drops the `apiKey` call and sets the header directly:

```java
AnthropicClient client = AnthropicOkHttpClient.builder()
    .putHeader("X-Api-Key", apiKey)
    .build();
```

In PHP a middleware swaps the headers:

```php
use Anthropic\Client;
use Psr\Http\Message\RequestInterface;
use Psr\Http\Message\ResponseInterface;

$sendXApiKey = fn (RequestInterface $request, callable $next): ResponseInterface => $next(
    $request->withoutHeader('Authorization')->withHeader('X-Api-Key', $apiKey)
);

$client = new Client(apiKey: $apiKey, requestOptions: ['middleware' => [$sendXApiKey]]);
```

The engineer rejects client-level `extraHeaders` in PHP. Any request with its own `extraHeaders` overrides them, and that includes every endpoint under `$client->beta` that needs a beta header.